**Our shared base config sets `OTEL_LOGS_EXPORTER` for every service, to a value only our other apps understand. Harmless for self-hosted Claude Managed Agents, right? It was on 0.18.0.**

It was harmless because 0.18.0 ignores the variable. Release 0.20.0 reads it and accepts only `otlp`, `console`, or `none`. With any other value, the server doesn't start.

Unset `OTEL_LOGS_EXPORTER` for the server unless you want to export the server log. Don't switch it to `otlp` merely to get past the startup check: that value sends the log to your OpenTelemetry collector, and the log's lines can identify people. Choose `otlp` only when you intend the server log to go to that collector.